An IT manager at a university press is preparing a quarterly review of the integrations and add-ons that staff use with Claude. His current method is a spreadsheet that department heads fill in from memory, and he asks a Go developer for real activity data.

Two beta organization analytics methods in the Anthropic Go SDK supply it. `client.Beta.Organization.Analytics.Connectors.List` calls GET /v1/organizations/analytics/connectors for connector activity, and `client.Beta.Organization.Analytics.Plugins.List` calls GET /v1/organizations/analytics/plugins for plugin activity.

```go
// connQuery is an anthropic.BetaOrganizationAnalyticsConnectorListParams
connectors, err := client.Beta.Organization.Analytics.Connectors.List(ctx, connQuery)

// pluginQuery is an anthropic.BetaOrganizationAnalyticsPluginListParams
plugins, err := client.Beta.Organization.Analytics.Plugins.List(ctx, pluginQuery)
```

`client` stands for the SDK client and `ctx` for a `context.Context`. The first result is a `*pagination.PageCursor` of `anthropic.BetaAnalyticsConnectorActivity` items, and the second is a `*pagination.PageCursor` of `anthropic.BetaAnalyticsPluginActivity` items.